A zip downloaded from a Git host can carry a commit in its archive comment, and plugin marketplace validation in the Plugins API (Claude Enterprise only, not with HIPAA readiness enabled) echoes that value unverified as `commit_sha`. With no such comment the field is null, and an upload never has a branch reported. A repository check instead returns the commit actually read, plus the branch read by name. No branch is given if the request used a commit SHA, or if the default branch was read with none named or set. The branch field is `ref`.